**Bundling a database server with a Claude Code plugin**

Consider a plugin that carries its own server program at `servers/db-server`, a `config.json` beside it at the plugin's top level, and a need for the `DB_URL` environment variable. The plugin locates both files through `${CLAUDE_PLUGIN_ROOT}`, its installation directory, and passes the variable in `env`. Together these settings form a stdio Model Context Protocol (MCP) server definition, which Claude Code reads from `.mcp.json` at the plugin root:

```json
{"mcpServers": {"database-tools": {
  "command": "${CLAUDE_PLUGIN_ROOT}/servers/db-server",
  "args": ["--config", "${CLAUDE_PLUGIN_ROOT}/config.json"],
  "env": {"DB_URL": "${DB_URL}"}
}}}
```